A group using Claude Science may request a new external database, and the organization needs an agreed way to review the network allowlist when that happens. It also has to settle ownership of each catalog skill, the quality control a skill passes before leaving its author's group, and retention of provenance bundles for analyses feeding regulatory or publication outputs. These governance questions should be answered ahead of scaling rather than afterward, according to Anthropic's Claude Science adoption roadmap.